**Q: First time using this. Will `/claude-api latency-optimize` start rewriting my code the moment I run it?**

That depends on what you ask this claude-api skill workflow for. A bare subcommand, a question, a request for links or "change nothing" doesn't authorize edits. In those cases it describes the diff and offers it.

A request for changes is already a yes to edit. "Make it faster", "find what you can" or an idea to try lets it modify the working tree without asking again. Those edits stay uncommitted and are made one at a time or each as its own patch, so you can revert any one alone. Spending and committing still need a separate yes, and if you're away, the application's files are left as they were.